An organization on Google Cloud (Anthropic managed) that wants a new CMEK external key config places the Claude API path after a Google-side prefix. That prefix holds the project, the `global` location and the segment `claudeOrganization/invoke`; the path `/v1/organizations/external_keys` follows it directly, which is why `v1` occurs twice in the address:

```
https://claude.googleapis.com/v1/projects/$ANTHROPIC_GOOGLE_CLOUD_PROJECT/locations/global/claudeOrganization/invoke/v1/organizations/external_keys
```

Sending a POST there runs the beta endpoint called Create External Key.